Showing an operator which kind of refusal occurred, and the reason given for it, means unwrapping nested Optionals in the Claude Java SDK. A Claude API response whose stop reason is `StopReason.REFUSAL` carries a details object behind one `Optional`, and its category and explanation each sit behind another. The code therefore prints a field only when it is present, starting from `response.stopDetails()` and continuing to `details.category()` and `details.explanation()`.

```java
response.stopDetails().ifPresent(details -> {
    details.category().ifPresent(c -> System.out.println("Refusal kind: " + c));
    details.explanation().ifPresent(x -> System.out.println("Reason: " + x));
});
```